Zoom Meeting SDK events differ from Zoom webhooks and WebSockets in scope, location and authentication, according to the Zoom plugin's guide "Retrieve Meeting Details and Subscribe to Events" in anthropics/knowledge-work-plugins. Meeting SDK events are meeting-specific, covering only the joined meeting. They run client-side in the browser and authenticate with an SDK signature, which is a JWT. Webhooks and WebSockets are account-level, covering all meetings, run server-side, and authenticate with an OAuth access token.